**Could someone paste a sample upstream allowlist for the Claude Platform MCP tunnel proxy? I want the usual private networks plus localhost while I experiment.**

This goes in `config/mcp-proxy.yaml`:

```yaml
upstream:
  allowed_ips:
    - 10.0.0.0/8
    - 172.16.0.0/12
    - 192.168.0.0/16
    - 127.0.0.0/8       # loopback, for local testing only
```

The first three entries repeat the RFC1918 ranges that the proxy dials by default. They are written out because `allowed_ips` replaces that default as soon as it is set. The fourth entry adds loopback, which is meant for local testing only, so leave it out of any other deployment. This list controls which upstream MCP server addresses the proxy will connect to, which is how it guards against SSRF. MCP tunnels on Claude Platform are in research preview.